**Questions and answers on evals for a subagent migration**

These answers follow Anthropic's October 22, 2026 article "Building agents: When to fold subagents into your main agent loop", which covers moving from an orchestrator with specialist subagents to a single agent loop.

*What comes first?*
An eval set that can show whether a subagent should be folded into the main loop. Anthropic has seen one structure work: a shared end-to-end set owned by a central team, plus smaller sets shipped with each skill by its owning team.

*How large must the set be?*
Anthropic says a set of 10 golden examples is enough to start.

*What should be graded?*
A rubric applied to the agent's final message is a good starting point for answer quality. While the orchestrator remains, routing accuracy should be tracked too, meaning whether it picked the right subagent. Once a subagent is folded in, the check becomes whether the right skill was loaded or the right tool called.

*Which evals matter most when comparing architectures?*
Task-completion evals, which Anthropic advises working toward over time.

*What if internal systems are hard to replay?*
Anthropic acknowledges that this, along with user engagement that is hard to simulate, can make the work complex. Internally it has had success recording timestamps on important events so that they can be replayed later as targeted evals.

*Is one run per task enough?*
Anthropic advises more than one. On a sample support agent, a fold cut latency but broke a passing process, because the main agent held the order lookup tool and answered without asking the shipping specialist for the delivery date. That failure surfaced in only one run out of two. Before each change, the eval should cover every chain of agents that runs together in production and every rule the agent must not break.